**Q: I'm new to this. If I hook Smartsheet up to Claude, does it only see what's in a sheet right now, or can it look into history as well?**

It has tools for history as well as for general sheet information. The Smartsheet connector, listed in the Claude marketplace on claude.com, includes three tools in this group. `get_sheet_summary` retrieves a summary of a sheet, `get_cell_history` retrieves the history of a cell, and `get_sheet_version` retrieves a sheet's version. A question about how a particular cell has changed falls to `get_cell_history`, while a request for an overview of a sheet matches `get_sheet_summary`.